**Pinned background sessions in Claude Code 2.1.147**

Pinned background sessions are sessions marked with `Ctrl+T` in `claude agents`. Claude Code 2.1.147 gave them three behaviors. They stay alive when idle, they are restarted in place to apply Claude Code updates, and under memory pressure they are shed only after non-pinned sessions.